Thirty days is how long Anthropic keeps program usage, on every program surface, for organisations working under a program grant. An organisation's existing zero-retention or custom-retention agreement does not extend to that usage, and zero data retention cannot be chosen. The usage is processed on Anthropic's first-party service and is never used by Anthropic to train models or improve products. These terms are set out in the Binder Gauntlet guide, which covers de novo miniprotein binder design within that program.